A cardiology fellow is choosing among three ways to judge a new therapy: how far blood pressure falls on average, what share of patients respond, or how long until the disease progresses. He wonders how a protocol tool would sort them.

The clinical-trial-protocol skill in Anthropic's anthropics/healthcare GitHub repository classifies a primary endpoint into one of three types during Step 4. Continuous covers a mean change or score change, such as "Mean change from baseline in systolic blood pressure". Binary covers a proportion, success rate or response rate, such as "Proportion of participants achieving treatment success". Time-to-event covers survival or time to progression. The skill notes that time-to-event is not commonly used as a primary endpoint in Phase 2/3 but is possible. The type matters because it decides which parameters Claude asks for, and the skill's sample size calculator may not support time-to-event.